**The API accepted a workspace limit above our org limit**

*I set a workspace rate limit programmatically and accidentally made it higher than our organization's. No error. Did I just get extra throughput?*

No extra throughput came with it. When a workspace limit exceeds the organization's, the Rate Limits API stores your value but enforces the lower of the two, which in your case is the organization's limit. Workspace limits on Claude Platform can hold a workspace below the organization's limits and can never raise them.

The Rate Limits API reads your current organization and workspace rate limits as well as setting workspace rate limits. Your script can therefore read the organization's limit first and compare it with the value it's about to set.